**Questions and answers: running Claude after the launch period**

**What do admins do in Phase 3, Scale and Monitor, of a Claude rollout?**
They bring workshops to the remaining departments and set two cadences, a monthly champion check-in and a quarterly governance review. They stand up or formalize an AI Enablement CoE that owns the skill library and advanced capabilities. Measurement shifts from activity (WAU, sessions) to outcomes (time saved, use-case ROI), reported quarterly.

**And champions, the adopters who lead their departments?**
Each quarter they curate skills, the instructions that tell Claude how to do a task. Winners are promoted to plugins (packages of skills and connectors), stale skills are archived and duplicates are merged. Champions also onboard their replacements as people rotate and add plugins and skills enablement to new-hire onboarding.

**How can an organization tell it has reached steady state?**
All major departments have an owned plugin and an active champion, champions outpace the program team in adding skills to the library, and quarterly ROI reporting reflects business value in addition to time saved.

**Is time saved a sufficient metric?**
No, and neither are login counts. Add outcome-based measures, including net new work completed and qualitative feedback on use cases.

**Are settings final by this stage?**
No. Connectors and governance posture (how freely skills and plugins are created and shared) should be revisited with usage evidence. A proof point that works de-risks the next approval better than another security review.

**Which habit should outlast the rollout?**
Reassignment. Every quarter, and whenever a champion changes teams, ask who now owns each plugin and each scheduled task (a saved prompt that Claude runs on a cadence), then move ownership deliberately. Give Claude more to run alone where output has earned it, and return a task to a person where it hasn't.